After two pauses on the same curriculum plan, a school-district planning tool builds its third Claude Message Batch request. The developer's draft code attaches only the newest response, on the assumption that the token stands in for everything earlier.

Under Resumable Messages (beta, header `resumption-2026-10-08`), Claude needs its earlier output to continue. The resuming request ends with a single `assistant` message, and that message holds the `content` blocks (`Content` in C# and Go) from every response in the turn. These `params` carry blocks from both earlier responses:

```json
{
  "model": "claude-opus-5-6",
  "max_tokens": 32768,
  "messages": [
    { "role": "user", "content": "Write the grade 7 science plan." },
    { "role": "assistant", "content": [
      { "type": "text", "text": "Block from response one..." },
      { "type": "text", "text": "Block from response two..." }
    ] }
  ],
  "resumption": { "type": "enabled", "token": "Er0BCkYIBxgC..." }
}
```

There is one exception: when no block is complete yet, the request adds no message at all.